`SINGLE`, `PREFIX` and `ADJACENT` are the three values available for the `layout` of a Zoom batch job's output. Beside `layout`, a request can specify `destination`, `uri` and AWS credentials under `auth.aws.*`. These subfields make up the `output` object of a Zoom AI Services Scribe batch job, which is sent to `POST /aiservices/scribe/jobs`. The partner-built Zoom plugin in Anthropic's knowledge-work-plugins repository lists them in the API reference of its scribe skill.